A complete copy of a Claude Enterprise organization's conversations is assembled in two passes over the Compliance API. The first pass collects chat IDs and other metadata, page by page, from `GET /v1/compliance/apps/chats`, known as List chats. The second pass requests each ID's messages along with attached files and inline artifacts (structured documents that Claude produces within the chat):

```bash
curl --fail-with-body -sS \
  "https://api.anthropic.com/v1/compliance/apps/chats/claude_chat_01H5CWunD7RpVJ5bHa8RCkja/messages" \
  -H "x-api-key: $ANTHROPIC_COMPLIANCE_ACCESS_KEY" \
  -H "anthropic-version: 2026-10-21"
```

The endpoint behind this `/messages` path is named Get chat messages.